The claude-api skill's `shared/evals/report/SCHEMA.md` defines the fields to consult when a Claude app's eval results land in a different shape; writing a custom adapter for such results is a feature of the full viewer. Its part titled "Pages beyond `report.html`" covers extra pages. When a user asks for something the deliverable lacks (with the lite report, possibly a chart, an on-page diff or a dashboard), it is built beside the deliverable, never in place of it, and it is not offered unprompted.